**`stop_reason` as a three-way branch**

`stop_reason` determines your next request when you use async tools on the Claude Messages API and a response holds a `server_tool_use` or `mcp_tool_use` block without a result.

| Value | Next step |
| --- | --- |
| `pause_turn` | Return the response, with no `user` message following it |
| `tool_use` | Answer the response's `tool_use` blocks in a single `user` message |
| Anything else, such as `max_tokens` | Keep the response out of `messages` |

A block counts as having no result when no later block in the response uses its `id` as `tool_use_id`.